The 20-block lookback window of Claude prompt caching can miss an entry by a single position. Consider a Messages API conversation whose last cache write was at block 15. The following request has 35 blocks, with its sole `cache_control` breakpoint on block 35. The system checks blocks 35 down through 16, finds nothing, and there is no cache hit. Adding a second breakpoint at block 15 opens another lookback window at that spot, and it finds the stored entry.